**Can the developer make the purchase himself?**

A music school wants practice reminders written for each student's instrument and level. Its freelance developer can deploy code to the school's Google Cloud project, but he has never bought anything on the school's billing account and isn't sure that he can.

Claude Models on Google Cloud (Anthropic managed) begins with a Marketplace subscription, and subscribing requires permission to purchase in Google Cloud Marketplace on the billing account. He should confirm that he has this permission or ask someone who does to take this step.

That person opens Google Cloud Marketplace, finds the **Claude Models on Google Cloud (Anthropic managed)** listing, clicks **Subscribe** and completes the purchase flow. They then go back to the listing and click **Manage on Console**. The Claude page in the Google Cloud console opens, and setup continues from there.